Results from `GET /v1/organizations/spend_limit_increase_requests` start with the most recent request. This endpoint of the Spend Limits API lists Claude Enterprise members' requests for a higher spend limit and offers two filters. `status[]` takes `pending`, `approved`, and `denied`, and `actor_ids[]` selects particular requesters. A request whose requester has stopped being a member of the organization is left out. The call requires an Enterprise Admin API key with `read:spend_limits`. List parameters repeat the bracketed name once per value:

```text
status[]=approved&status[]=denied
```